# Which MCP Security Interest Group topic matches your concern?

The Security Interest Group (Security IG) of the Model Context Protocol (MCP) community keeps a list of discussion topics, each with a status and a place for a champion. The charter, last changed on 2026-08-26, names five. Use this guide to match a concern to one of them.

**Your question is about disclosing vulnerabilities in MCP SDKs.** The topic is SDK vulnerability disclosure. Its status is "In progress", and the group's facilitators champion it.

**A server changed after it was approved.** Look at runtime drift, the group's term for tool, schema or behavior changes that follow approval. The topic concerns the semantics of `list_changed` once approval has been given. It is open, and nobody is listed as champion.

**You doubt the integrity of a server package or binary that runs locally.** Supply-chain integrity is the match. The unsettled point is where it belongs: in the protocol, in the registry, or in a companion standard. This topic is open and lacks a champion.

**You need to reason about the identity of a tool when several servers are involved.** Tool identity across servers is on the list as open, again without a champion.

**You are unsure how binding a capability declaration is.** The question of whether such declarations are hints or contracts is shared with the Tool Annotations IG, which owns the annotation model itself. Its status is open, and no champion has been assigned.

To join any of these conversations, use the `#security-ig` channel on the MCP Contributors Discord.